An application built on the Claude API can split its work between an inexpensive model and a highly capable one instead of running everything on a single model. After comparing models for accuracy, response quality, edge case handling and cost, a developer may find that neither tier alone gives the tradeoff the project needs. Using a lower-cost Claude model alongside a frontier model is a further option in that situation. Claude Platform calls this arrangement a multimodel strategy.